**Same filesystem or not: when upload confinement holds**

Ask where the browser runs before trusting upload limits. If it shares a filesystem with your SDK process, a path outside the upload roots is refused, even one reached through a symlink, because paths are resolved with symlinks followed before the comparison. If the browser is remote, those checks examine the SDK process's files rather than the browser's, and give no protection. That is the behavior of `BetaNodeFilePolicy` (TypeScript) and `BetaLocalFilePolicy` (Python), the file policy classes of Claude's browser toolset, currently in beta.